**End-state check for Claude agents**

The end-state check is the primary eval grader for a Claude coding or tool-using agent that acts on an environment. It is a programmatic check run on what the agent left behind. Each case executes in a disposable workspace, such as a throwaway checkout or container. The grader then confirms that hidden tests pass, the diff applies cleanly and touches only the intended files, the linter and typechecker are clean, expected files, rows or API side effects exist, nothing off-limits was touched, and steps stayed within budget.